An organization planning its own registry of Model Context Protocol (MCP) servers might consider copying the official code and deploying it. Doing so means taking on all maintenance and operation of the fork alone, with no help available from the maintainers. The reason is that the codebase behind the official MCP Registry, a preview service, was not built with self-hosting in mind.